Bea upgraded Claude Code on her personal Pro account and saw `(auto-updated)` on the startup model line. At work, on a Team plan, she saw nothing similar, although she had saved Fable 5.1 in both places.

Claude Code moves a `claude-fable-5-1` model saved in user settings to the `fable` alias, the short name that gives Fable 5.2 outside Claude apps gateway sessions. The timing depends on the plan.

On a Pro, Max, or Ultra plan, the move happens the first time v2.1.321 or later runs, and the startup model line in the terminal can show `(auto-updated)` once.

On a Team or Enterprise plan, the move waits for the organization's settings, so it can come at a later startup or not at all. It applies from the next session, with no `(auto-updated)` line. At work, Bea runs `/model` to check her model.